**Q: Can the judge still ask workers questions once the `siege` rounds are over? Is there a limit?**

It can, within two caps. In both the draft step and the refine steps of the math-proof plugin's `siege` skill, the judge sub-agent may write targeted deep-reasoning queries to settle a load-bearing point or gap in the proof. They go in the run directory DIR as the next unused `DIR/extra_q{k}.md` files. The judge may write at most 3 in a single step, and none at all once `DIR/extra_q10.md` exists. Whenever it writes such queries, it must say so in its reply.